To set up a Google Ads Search campaign from a Claude chat, with its ad groups, responsive search ads, sitelinks and callouts, an advertiser can use Windsor.ai for Paid Media. The same plugin handles later upkeep: switching campaigns, ad groups and ads between paused and enabled, adding, pausing or removing keywords, adding or removing negative keywords, and building Customer Match lists. Each change needs the user's confirmation, which Claude requests, and newly created campaigns and ads begin paused or in draft.